**Two jobs for the same fragments**

Every piece of tool input that the Claude API streams can serve two purposes. It can trigger something immediately, such as printing the next lines of a long poem, and it contributes to the complete input that the tool will eventually need. These are separate concerns, and an application does not have to own both. It can respond to each `partial_json` fragment as it comes in and delegate the building of the full input, where the SDK offers one, to the accumulator helper.